A deputy general counsel is installing several legal assistants and dreads describing his company to each one. The plugins in Anthropic's claude-for-legal repository share a company profile for that reason, stored at:

```
~/.claude/plugins/config/claude-for-legal/company-profile.md
```

The privacy-legal plugin's cold-start interview, its setup skill, looks for this file. If it exists, Claude is told to read it and show a one-line confirmation of name, practice setting, company, industry and jurisdictions; he can say "update" to change it. Once he confirms, the company questions are skipped. If the file is absent, privacy-legal is the first plugin he has set up, so the interview asks those questions and writes the profile from the template at `references/company-profile-template.md` in the plugin root. The other legal plugins then read it and skip them.